EFS program requirements go further than deadlines for Anthropic's alerts. For Enterprise Frontier Safeguards, in beta on Claude Platform, the Verification Portal can also ask a company to confirm that it will use phishing-resistant multi-factor authentication and separate its traffic. **Internal use** organizations, where only the company's team uses Claude, separate traffic with workspaces within 2 weeks. **Customer use** organizations, whose product or service is used by outside people, separate it with user profiles before serving customers. If the scope of a requirement is unclear, raise it with the Anthropic account team or support before accepting the terms.